# Federation issuers in the Anthropic Terraform provider

The Anthropic Terraform provider is published under the source address `anthropics/anthropic` and is in public beta. Among its data sources is `anthropic_federation_issuer`, which represents a registered external OIDC (OpenID Connect) identity provider. Such a record names an outside identity provider that the organization trusts for the RFC 7523 jwt-bearer grant, the exchange in which a JSON Web Token (JWT) is presented as an assertion.

Two attributes identify the issuer in different ways. The `name` attribute is a slug that an admin chose. The `issuer_url` attribute holds the value of the `iss` claim, and an incoming JWT must match it exactly.

Signature verification depends on signing keys, and the `jwks` attribute describes how they are obtained. JWKS stands for JSON Web Key Set. The attribute has three nested blocks, `discovery`, `explicit_url` and `inline`, each corresponding to one way of getting the keys.

Time limits come from `max_jwt_lifetime_seconds`. This number caps the spread between an assertion's `iat` (issued-at) claim and its `exp` (expiry) claim for assertions from that issuer. Its range is 1 to 176400 seconds, so the longest possible setting is 49 hours. Both claims have to be present in the assertion, and one that lacks `iat` is rejected.

Taken together, these attributes describe whom the organization trusts (`issuer_url`), where the verification keys come from (`jwks`), and how long an assertion's stated lifetime may be (`max_jwt_lifetime_seconds`).